**Q: What actually influences how often Claude Sonnet 5.6 writes those little notes before its tool calls? Some of my Claude API runs are full of them, others have barely any, and I can't spot the pattern.**

**A:** Two conditions lower the rate of these notes, which are called progress updates (a beta feature, returned as text with `display: "updates"` and the `thinking-display-updates-2026-08-18` header). Claude Sonnet 5.6 writes fewer of them at a higher effort setting, and it writes fewer in long chains of tool calls. Compare your quiet runs with the talkative ones on both points.

Some gaps are normal in any run: each tool call has at most 1 update before it, and Claude can skip any of them. On Claude Sonnet 5.6, remarks no longer than a sentence or two stay `text` blocks.